**Q: I'm filling in the Brand Voice guideline template and have nothing for a couple of headings. I should keep them with blank placeholders so the structure stays complete, right?**

No, remove them. The guideline template in Tribe AI's Brand Voice plugin for Claude Cowork is a raw markdown outline for generated brand voice guidelines, with bracketed placeholders such as `[term]` and `[description]` to fill in. Its usage notes say, "Omit sections with no data rather than including empty placeholders." The same instruction appears in the template's introduction. A finished guidelines document can therefore have fewer headings than the template does, because any part with no data behind it is dropped.